"The admin page says it's ready, so the problem must be my server," reasons a developer at an elevator-maintenance firm whose technicians can't get service histories through Claude.

That conclusion doesn't follow. On a Claude Enterprise MCP tunnel's page in claude.ai, **Ready** doesn't show whether the tunnel client is connected. The connection has to be checked separately, and if the client never connects, its `doctor` command shows which check fails.

A second status on that page matters just as much. While the page shows **Needs certificate**, Claude sends the tunnel no requests at all, so silence on the MCP server is expected until the tunnel has a certificate.

An Owner or Primary Owner can open the page from **Organization settings > Tunnels** to see which of the two statuses applies.